**Inline charts and token-by-token replies in an agent chat**

Interactive charts that appear directly in a conversation can come from an agent's custom tools, as one Anthropic example shows with a personal finance assistant. Replies in that app arrive one token at a time, and every chat thread is tied to a managed session, where the agent loop runs server-side. Both the thread mapping and the token streaming are the work of the AG-UI adapter for Claude Managed Agents, a beta feature of Claude Platform. The app is the CopilotKit (AG-UI) quickstart, at `managed-agents/copilot-kit-ag-ui` in `anthropics/claude-quickstarts` on GitHub.